**Which method gives me events instead of one finished reply? (Claude API, C#)**

*Users stare at a blank screen until Claude finishes. I want the pieces as they come. What do I call in the C# SDK, and how do I loop over the result?*

Call `client.Messages.CreateStreaming(parameters)`. The argument is a `MessageCreateParams`, which holds the model, the token limit and the messages. The stream yields items of type `RawMessageStreamEvent`, and you read them with `await foreach`:

```csharp
await foreach (RawMessageStreamEvent streamEvent in client.Messages.CreateStreaming(parameters))
{
    // handle streamEvent here
}
```

Keep in mind that in the Claude API C# SDK every pass over a stream sends a new request. If you will want the final `Message` as well, collect the events with an aggregator during this same loop.